Priyanka leads a small agency whose three clients each pay for Claude differently: one through Amazon, one through Microsoft, and one with a plain API key. She worries that she needs a separate coding tool for each engagement.

She doesn't. The Claude Code CLI works on every provider: a Claude subscription, the Anthropic Console, Amazon Bedrock, Claude Platform on AWS, Google Cloud (Anthropic managed), Google Cloud (Google managed), and Microsoft Foundry. The difference between her clients lies in the features around the CLI, because the way you authenticate determines which Claude Code features are reachable. Web search in the CLI, for example, is unavailable on Amazon Bedrock but available on Microsoft Foundry and the Anthropic Console. Before promising a client a particular feature, Priyanka should identify the authentication method for that job and check the feature against that provider.